**Q: Which mistake hurts more in a Claude cost search: testing a tier that turns out too expensive, or skipping one that would have won?**

Skipping it. A tier kept by mistake costs little, since the staircase walk over model tier × effort probes it at low effort, its cheapest cell. A fail there still pays off by pruning a whole effort column, because lower tiers are presumed to fail at that effort too.

A tier excluded by mistake produces no signal. The only recovery is the on-fail extension trigger, which probes the excluded tier's low cell when the top row's low cell fails and that row's passing cells price near the excluded tier. Given that imbalance, the cost-plausibility screen keeps any doubtful tier in the grid.